**Q: There's a toolbar of tiny icons on a page I'm automating, and they're hard to make out in a full screenshot. Does the browser toolset in Claude's Messages API have some way of getting a closer view?**

It does, through the `zoom` action. `zoom` returns a cropped screenshot of a viewport region, scaled up for closer inspection, which is useful for small icons, buttons or text.

You describe the area with `region`, an array of exactly four numbers (`minItems: 4`, `maxItems: 4`) in the order [x0, y0, x1, y1]. The numbers are viewport pixels, the same coordinate space that a full screenshot uses.

```json
{"region": [0, 0, 400, 60]}
```

`BrowserZoomInput` also accepts an optional `tab_id`.